**Keeping credentials out of reach of agent tool calls**

Tool calls from a Claude Managed Agents agent run locally on the worker host of a self-hosted sandbox (beta), so they could read a key placed on that machine. For this reason, session creation and queue stats checks happen elsewhere: on your own computer, with an SDK or the `ant` CLI. On the Claude API, the credential that stays on your computer and away from the worker host is your Claude API key.